**Which Claude Code plugin handles `.swift` files**

Files whose names end in `.swift` are the ones covered by the Swift language server plugin for Claude Code. A developer who wants code intelligence on such files can look in Anthropic's `anthropics/claude-plugins-official` repository for the plugin named swift-lsp, which is built around the SourceKit-LSP language server. Its documentation names a single supported extension, `.swift`.